A C++ programmer maintains a Zoom session client that runs on servers with no sound hardware. He has been creating fake devices at the operating-system level and asks whether there is a cleaner way to do it from inside his program.

There is, according to the Zoom plugin's PulseAudio guide for the Zoom Video SDK for Linux (in anthropics/knowledge-work-plugins). For Docker or headless use, the guide calls it the "Better Approach" to use the SDK's own virtual audio speaker and mic instead of PulseAudio virtual devices made with `pactl load-module`. He sets both on the session context:

```cpp
session_context.virtualAudioSpeaker = new VirtualSpeaker();
session_context.virtualAudioMic = new VirtualMic();
```

The `virtualAudioSpeaker` field takes a `VirtualSpeaker` object and `virtualAudioMic` takes a `VirtualMic` object.